**Troubleshooting: Claude Tag reports that an AWS request was refused**

*Applies to:* IAM roles connected to Claude Tag under **Cloud roles** on the **Federated agent access** page.

First, check where the request was made. Federated connections, AWS roles included, work only in agent sessions such as a Slack channel. A request from a direct message with `@Claude` or another personal session fails, so repeat it in a new thread in a channel where the connection applies.

If the session is right, look in CloudTrail for the sign-in, an `AssumeRoleWithWebIdentity` event, and match what you find.

**No sign-in event exists.** Claude didn't sign in to AWS. Confirm that the requested host is in the connection's **Allowed hosts** and that no allowed domain takes priority over it. Look closely at wildcards, which cover subdomains only: `*.s3.us-west-2.amazonaws.com` doesn't match `s3.us-west-2.amazonaws.com`. For S3, each region needs both the plain host and the wildcard, since the AWS CLI and SDKs use either form. For `us-east-1`, add the older global address `*.s3.amazonaws.com` as well.

**The sign-in shows an invalid-token or provider error.** The usual cause is an IAM identity provider URL that differs from the issuer. It has to match `https://identity.anthropic.com/agents` exactly, with the `/agents` path.

**The sign-in shows `AccessDenied`.** The role's trust policy turned the token down. Review the `sub` condition, which limits the role to your organization's agents, and the condition-key prefix, which is `identity.anthropic.com/agents:`.

**The sign-in succeeded, but an action was denied.** AWS refused the action itself. Start with the role's permissions policy, then move on to any bucket policy, permissions boundary, or service control policy.